An engineer on call at a logistics company inherits a broken Zoom integration. Zoom keeps refusing its requests, and he has no idea where to begin looking. He would like an ordered list instead of guesses.

The Token + Scope Playbook, a troubleshooting file in the partner-built Zoom plugin in Anthropic's knowledge-work-plugins repository, diagnoses Zoom REST API token failures in five steps:

1. Identify the OAuth app type, either Server-to-Server OAuth or User OAuth.
2. Verify the rules for the `me` keyword.
3. Confirm that the scopes match the endpoint.
4. Check token expiry and refresh.
5. Confirm the token's account and app.

The app type comes first, and two later steps depend on it. User OAuth uses `users/me/...` while Server-to-Server OAuth does not use `me`, and the playbook's refresh advice also differs between the two types.